So that a session reading untrusted contract text can do nothing except emit findings, the Claude for Healthcare contracts skill gives each document to a one-shot extraction session with all tools turned off by `--disallowed-tools "*"`. Tool-holding reader agents appear in just two cases: the rescue pass, which picks up documents left unfinished, and surfaces lacking a `claude` CLI. The tool-less pass is what the skill's README calls the primary sweep.